Kenji's nightly job copies his retailer's Anthropic organization members into a data warehouse. To decide whether to keep fetching, it checks if the last batch "looked full", and he does not trust that guess.

The response of the Claude API's beta List Users endpoint, `GET /v1/organizations/users`, answers the question directly. It has four top-level fields:

- `data` is an array of `BetaOrganizationUser` objects, one per member.
- `first_id` is the first ID in `data`, a string or null.
- `last_id` is the last ID in `data`, a string or null.
- `has_more` is a boolean that says whether more results exist in the requested page direction.

Kenji's job can load `data`, continue while `has_more` is true and stop once it is false. His parser should also allow null for `first_id` and `last_id`.